**Why agents fall behind on a team's work**

AI agents have trouble staying current when most of a team's work is kept in private documents and direct messages. To avoid this, a team looks at where its information sits before agents arrive, and asks whether both people and agents can reach and search what they need. Claude Academy's "Building Effective Human-Agent Teams" course calls this readiness check "open and searchable" and lists it in its organizational checklist.